**Q: Do Claude Code's trace spans carry token usage and the responding model? And does the input count leave out cached tokens, as I'd expect?**

The spans carry both, but the input count does not leave cached tokens out. Claude Code 2.1.331 (November 23, 2026) added these attributes to `claude_code.llm_request` trace spans:

- `gen_ai.usage.*`
- `gen_ai.response.model`
- `gen_ai.operation.name`

`gen_ai.usage.input_tokens` includes prompt cache tokens. If you build a dashboard on that attribute, don't label it as uncached input, and don't add prompt cache tokens on top of it, because they are already in the number.